**Order of waiting permission prompts in Claude Code 2.1.287**

Waiting permission prompts in Claude Code are shown oldest first as of version 2.1.287. The result is that a newly arriving prompt no longer covers the one you are reading. One exception remains: prompts with a countdown still open on top. The previous release, 2.1.286, had added a count such as "2 of 5" when several requests stack up.